**Q: I filter Claude Code's plugin installed events for the name `third-party` to count unofficial installs, the same way I do for loaded events. I get nothing back. Why?**

The two OpenTelemetry events hide names differently. Claude Code's plugin loaded event writes the literal string `third-party` into the name fields for community and third-party plugins. The plugin installed event doesn't do that: for non-official plugins, meaning those outside the official marketplace tier, it omits the name fields instead. Your filter is looking for a value that the installed event doesn't report.

Look for installed events with the name fields missing, or set `OTEL_LOG_TOOL_DETAILS=1`, in which case the fields are no longer omitted for non-official plugins.